An analytics consultant, Tomasz, looks after tracking for several clients. Some use containers for the web, others server containers, and he worries that an assistant might push an edit live before he has looked at it.

The Claude marketplace listing for Google Tag Manager by Markifact speaks to both concerns. The plugin relies on Markifact's Google Tag Manager MCP, and according to the listing this MCP does four kinds of work: it reviews containers, creates and updates tags, triggers and variables, previews workspaces, and publishes versions. The listing says this applies to web and server containers alike, which matches Tomasz's mix of clients.

On control, the listing states: "Every change waits for your approval." By that description, when Tomasz asks for a new trigger or an updated variable, the change does not go ahead until he approves it.